"What do I actually have to do first?" asks a high school history teacher. A colleague told him that he could ask Claude aloud for a written handout, and he wants the steps before his free period ends.

There are two steps, as Anthropic's changelog entry of December 11, 2026 gives them. He starts voice mode, Claude's feature for spoken conversation, in a chat. Then he says what he needs, which in his case is a one-page handout for tomorrow's class. Writing a document is one of the tasks that the entry names, alongside making a presentation and updating a spreadsheet. After making the request, he can keep talking while Claude works, and he opens the finished document in the same chat. Giving Claude tasks in voice mode is in beta on the Pro, Max, Ultra and Team plans.